**A sales manager who builds the Monday review by hand**

Dana leads a team selling warehouse software. Every Sunday night she scrolls through a spreadsheet of open deals, guesses which ones are slipping, and types up notes for the next morning's meeting.

Claude Cowork fits this job. Claude Academy's "Pipeline reviews" use case is a sales workflow, listed at 10 minutes, in which Cowork scores each open opportunity, flags the at-risk deals with the reason why, and writes a review doc for the weekly pipeline meeting.

Dana puts her pipeline export, last week's review doc and her stage definitions in one folder, points Cowork at it, and asks it to score the deals, flag the risky ones and write the doc. Cowork writes the scored sheet and the review doc back to that folder.